**Q: A customer re-approved our app and clicked "Continue without a limit", so I figured their old cap was wiped and we're now uncapped. Right?**

Not right. In the Linked billing beta on Claude Platform OAuth, **Continue without a limit** saves no new spend cap (the monthly limit on what your app can bill that customer). It doesn't erase an existing one.

If this customer saved a cap for your app earlier, say $200 USD, that cap is still in force. If they never saved one, their default cap applies instead. To change the amount, the customer can use their Linked platforms page.

One condition: this describes a live app. Until your app is live, different cap rules apply, so results seen during testing may not match.